**To be forgiving, my MCP server returns `"contents": []` when someone reads a resource that doesn't exist. Seems friendlier than an error. Any problem with that?**

Yes, that behavior violates the specification. Under the Model Context Protocol (MCP) version 2026-07-28, servers MUST NOT return an empty `contents` array for a non-existent resource. The `contents` array is what carries a resource's data when a client reads it, and leaving it empty is ambiguous: the client can't tell whether the resource exists but has no content, or whether it doesn't exist at all.

The required response for a missing resource is a JSON-RPC error with code `-32602` (Invalid Params), which tells the client clearly that nothing was found at that URI.